Feature-flag fetching is how Claude Code turns some of its features on: the program retrieves flags from Anthropic, and those flags enable the features that depend on them. Such features are called flag-gated features. One consequence shows up on a fresh install. In the first session after you install Claude Code, a flag-gated feature can be missing. If Claude Code fetches its flags during that session, it saves them on the machine, and the feature is there at the next launch.